Claude Code handles the first step in making security and compliance a product workstream, according to the Launch stage advice in Anthropic's Founder's Playbook. Founders assess their current status by using Claude Code to scan their codebase against the specific compliance frameworks and standards that their target market requires. The playbook gives SOC 2, GDPR and HIPAA as examples of such frameworks, and says the scan will surface both vulnerabilities and compliance gaps.